**Q: Command for reviewing playbook proposals in the Commercial Counsel plugin? Do I pass it a file path?**

No path is needed. In the `commercial-legal` plugin from Anthropic's anthropics/claude-for-legal repository, the `review-proposals` skill is invoked like this:

```
/commercial-legal:review-proposals
```

It takes no arguments because it works from the pending proposals file, which holds the playbook updates that the plugin's playbook-monitor agent has proposed. The skill's examples also show a second case, in which the same command runs automatically after the playbook-monitor agent notifies the user:

```
/commercial-legal:review-proposals
(runs automatically after playbook-monitor notifies you)
```